In late July 2024, a developer at a grant-writing consultancy wanted Claude Sonnet 3.5 to produce a long proposal draft in one response. Her workaround was to request the draft in pieces and glue them together, and the seams showed.

A beta header addressed this. Starting July 15, 2024, Claude Sonnet 3.5 could generate outputs up to 8,192 tokens in length when the Claude API request carried a new header:

```
anthropic-beta: max-tokens-3-5-sonnet-2024-07-15
```

Adding that line to her requests let a single response run as long as 8,192 tokens, so a draft within that length needed no stitching. The capability was announced for Claude Sonnet 3.5 and was in beta at the time. It left beta on August 19, 2024, after which the header was no longer required.